**Comparison: 400, 401 and 403 from the Compliance API**

Three Claude Compliance API statuses share a rule: the request should not be retried as it stands. What must change before the resend differs.

| Status | What it points to | Action before resending |
| --- | --- | --- |
| 400 Bad Request | A syntactically valid request with a rejected parameter or header, or a Compliance API that is not enabled for the organization | Fix the cause that the message names, or enable the API |
| 401 Unauthorized | A key that is not recognized, has been deactivated, or has expired | Re-enable or replace the key |
| 403 Forbidden | A missing scope or the wrong type of key | Create a key with the missing scope, or use the right key type |

The 401 and 403 cases both involve the key, and they are easy to confuse. A 401 concerns whether the key is usable at all. A 403 generally concerns whether the key suits the request. When the problem is scope, the error type is `permission_error` and the message sets the scopes held beside the scopes needed:

```json
{"error": {"type": "permission_error", "message": "Missing required scopes. Got: ['read:compliance_activities'] Needed one of: ['read:compliance_user_data', 'read:org_audit']"}}
```

Here the key holds only `read:compliance_activities`. A new key with either `read:compliance_user_data` or `read:org_audit` meets the requirement.

Two cautions qualify the table. A 403 returned by a project or file delete can also mean that organization settings refused the delete. A 400 carrying `transcript_page_read_limit_exceeded` in `error.details.error_code` can occur with entirely valid parameters, and that same request should not be resent.